**I've already had Claude summarize my Function labs. Can it do more than summaries, like compare tests or pull up my eating plan?**

Yes. With the Function Health connector enabled in Claude (Pro, Max, and Ultra users in the United States), you can review your nutrition plans by asking:

```
Show me my nutrition plan.
```

Specific health questions work too, such as:

```
How's my heart health?
```

To track progress over time, ask:

```
How have my lab results changed since my last Function test?
```

Keep in mind that Claude is designed to help you understand your health information. It isn't designed to provide medical advice, diagnoses, or treatment recommendations, and those decisions belong with your physician.